In mid-2024, Hannah ran a script that asked a Claude 3 model to turn warehouse delivery notes into JSON. Replies opened with a friendly introductory sentence, her parser failed on it, and she patched the script with code that searched for the first brace.

Prefilling solved this for the Claude 3 and Claude 3.5 models of that time. Prefilling means supplying the beginning of Claude's response yourself. Here the prefilled text is a single opening curly brace:

```
{
```

Starting the response with `{` made Claude skip the preamble, the introductory text before the answer, and output the JSON object directly. The result was more concise and easier for programs to parse. The technique is recorded in the evaluation questions of the Claude Cookbook guide "Retrieval augmented generation" (July 2, 2024) and describes those models as documented then.